Ninety days is the lifetime of each server certificate that the setup component issues from a certificate authority (CA) you supplied to a Claude Enterprise MCP tunnel, and setup rejects a CA that expires before then. Installs of this kind are recognizable by `caSecret` in the Helm values or `--ca-dir` on the Docker Compose `setup` service. Their replacement steps place the CA key inside the deployment, so they suit only someone who supplied both a CA and its key. Those steps are the **Replace your own CA** procedure.